`scripts/validate.py` and `scripts/lint-tool-scope.py` are the two validators in Anthropic's Claude for Legal repository (anthropics/claude-for-legal). They check the structural invariants that the plugin loader depends on. The workflow notes of the contributing guide ask anyone who writes or edits a plugin there to run them, under the instruction "Run the validators."